**Worked example: matching a recruiter's day to the Ashby plugin for Claude**

Suppose a recruiter has connected Ashby to Claude. The plugin's marketplace listing promises instant access to applicant tracking system (ATS) data, including applications, open roles, candidate profiles and the pipeline. The steps below pair the recruiter's needs with the listed tools whose names match them.

**Morning overview.** The recruiter wants to know what is waiting and what is scheduled. The matching names are `get_pending_tasks` and `get_upcoming_interviews`.

**One open role.** To see where applicants stand, there is `get_job_pipeline`, and `get_interview_plan` matches a question about the planned interviews.

**One person.** For a closer look at an applicant, the list offers `get_candidate`, `get_interview_details` and `get_submitted_feedback`. These three complete the set of seven retrieval tools for candidates, interviews and pipelines.

Up to this point the recruiter has been asking questions and digging into hiring data. The listing also says that a user can take action without leaving the conversation, and it gives adding notes, moving stages and sending emails as the ways to do so.

**Acting on the findings.** Recording an observation about the applicant corresponds to `add_note_to_candidate`, and moving the application along corresponds to `change_application_stage`. If the person seems suited to a different opening, the relevant name is `consider_candidate_for_job`. A person who has no profile yet points to `create_candidate`. Those are the plugin's four action tools.